**I keep `ANTHROPIC_API_KEY` exported in my shell profile for everyday work. Will that matter when I update an OpenTelemetry destination from the terminal?**

Yes, on the Claude API it can make the request fail. When `ANTHROPIC_API_KEY` is set, the Claude SDK and the CLI send that key instead of your sign-in or token. Leave the variable unset for any request that adds, changes, or deletes a destination (the configuration that tells the API where to send spans). In a shell such as bash, clear it for the session first:

```bash
unset ANTHROPIC_API_KEY
```

Your role matters as well. Adding and changing destinations takes the admin role in a Claude Console organization, while the developer role can view them.